Priya runs engineering at a small travel startup whose app includes an AI assistant. She wants safety checks to run inside the application itself, at the moment the assistant is about to do something, and she is browsing the Claude marketplace for a plugin built around that idea.

Arcjet is listed there as a plugin, at claude.com/marketplace/plugins/arcjet. Its listing calls Arcjet "the runtime security platform that ships in your AI code" and describes what it offers as "Real-time security building blocks you call inside your app, before an action happens." That matches Priya's requirement on two points: the checks are called from her own code, and they run ahead of the action. To install the plugin, she uses the "Add to Claude" link on the listing page.